**Q: Mail sign-in is failing on self-hosted Claude Managed Agents. Is this something I fix in our settings, or do I open a ticket with whoever runs the mail server?**

The message text decides that. Look in the server log, or run `check-mail`.

If it contains `the server answered 535`, the fix is on your side: correct `mail.username` or the password, which is set in the `CMA_MAIL__PASSWORD` environment variable.

If it contains `the server offers no sign-in form this sender can use`, open the ticket. The mail server needs `PLAIN` or `LOGIN` sign-in turned on, and either one will do.

Restart the Managed Agents server after the fix in both cases.